A negative amount in an Excel data pack is written $(15.0), not -$15.0, and a year such as 2021 appears with no comma. Money figures such as $50.0 show a dollar sign, whereas operational counts such as 250 employees or 100 stores do not, and a percentage reads like 15.0%. Claude verifies these conventions under "Formatting - Years and Numbers" in the final delivery checklist of datapack-builder, a skill from Anthropic's investment-banking plugin in the financial-services repository on GitHub.